Halfway through sorting a large photo library, an assistant built on Claude Fable 5.2 makes call after call without a word to the user, although its system prompt asks for notes along the way. As a stopgap, the developer rotates canned messages such as "Still sorting".

A reminder fits better. Progress updates are the short notes that Claude writes between tool calls, and Claude Fable 5.2 writes fewer of them in long chains of calls. For a turn that goes quiet despite the system prompt, the app keeps a count of tool-calling steps that arrive with no update. Once there have been enough silent steps, it sends a turn-scoped system message asking Claude for one.

The notes are visible only on the Messages API, in beta, with `thinking.display` set to `"updates"` and the beta `thinking-display-updates-2026-08-18` sent with each request.